A bridge-inspection software firm budgets $5 input and $25 output per million tokens for Claude Opus 4.7. Finance asks which current Claude models would push spending above those rates if the team switched.

Only one would. Claude Fable 5.2 has a base price of $8 / $40 per million input / output tokens, while Claude Opus 5.6, Claude Sonnet 5.6 and Claude Haiku 5.5 are all listed below Claude Opus 4.7.

Claude Fable 5.2 is also the sole current model sharing Claude Opus 4.7's `high` default for the effort parameter on the Claude API; the other three default to `medium`. Effort steers adaptive thinking, in which the model decides how much to think, and on Claude Fable 5.2 that thinking is always on. Its reliable knowledge cutoff is June 2026, with a 1M-token context window and 128K max output.